**Q: I saw a SmartBear plugin in the Claude marketplace. What does it actually do, and how does it reach SmartBear's products?**

The SmartBear plugin, listed in the Claude marketplace on claude.com, connects Claude to SmartBear tools. The link between the two is the SmartBear MCP server: Claude reaches the SmartBear tools through that server. One listing covers a range of SmartBear products, among them BugSnag, Swagger and Zephyr, and the same SmartBear MCP server is the route for all of the tools it names. The plugin's marketplace page carries an "Add to Claude" link for adding it.